**My understanding is that when a research search is thin, the legal-clinic memo skill gives you choices, not just a dead end. Correct?**

Correct. When a configured research tool has thin coverage for a rule the memo needs, the memo skill in Anthropic's claude-for-legal repository has Claude report how many results came back and from which tool. It then offers four options. The first is to broaden the search query, and the second is to try a different research tool. The third is to search the web, with results tagged `[web search — verify]` and checked against a primary source before anyone relies on them. The fourth is to leave `[RULE TO VERIFY]` in place and stop.